A team that wants to commit a single MCP server configuration for Claude Code often finds that paths differ from one machine to the next and that API keys should not be written into a shared file. Writing a reference to an environment variable in place of the literal value solves both problems. References are accepted in a server's `command`, `args`, `env`, `url`, and `headers`, with the exception that some credentials, `NPM_TOKEN` among them, read as empty in a remote server's `url` and `headers`. Claude Code calls this environment variable expansion, and it works in `.mcp.json` files.